**An old price note in the repository**

A comment in a genealogy assistant's code says that cached prompt text on Claude Sonnet 5.5 costs $0.20 per million tokens to reread. The maintainer uses that number to check Anthropic's benchmark costs, and his cached portion comes out twice as high.

A cache read is input served from the prompt cache. The $0.20 USD figure was Claude Sonnet 5.5's launch price for it. For the benchmark runs of September 24, 2026, Anthropic applied the model's current cache-read price, $0.10 USD per million tokens, along with $2 USD per million input tokens and $10 USD per million output tokens. Those rates were applied to the token counts recorded for each run.

With 30 million cache-read tokens, his check should show $3, not $6. Cache-read prices differ by model, so the $0.10 rate belongs to Claude Sonnet 5.5.